**Up to 30 seconds for the last memory uploads**

Memory edits still waiting to be uploaded when a self-hosted Claude Managed Agents session finishes get a window of up to 30 seconds to be flushed to Anthropic. One last sync precedes that flush, and the local memory store directories are deleted after it. This end-of-session sequence belongs to the SDK worker that executes the session's tools on your infrastructure, `EnvironmentWorker`, which supports memory stores in Python, TypeScript and Go.